A scientist describes a research project to Claude in one chat, opens a new chat later, and finds that none of that description carried over. This is the expected behavior, because a fresh Claude chat starts with nothing from previous ones, and the background has to be provided again. The exception applies when memory is turned on.